**View skills missing on Claude Code v2.1.331**

**View skills** is an option on the `/mcp` page of a connected Model Context Protocol (MCP) server in Claude Code. On v2.1.331, that page can display a **Protocol** row while the **View skills** option is absent. Updating to Claude Code v2.1.332 or later is the fix, since some servers don't list their skills to versions earlier than that.